By late October, a vineyard assistant's harvest diary has become one long text file. The developer's handler sends back the whole diary on every read, even when the request includes a pair of numbers that the code has been ignoring.

Those numbers are `view_range`, part of the `view` command of the memory tool, the Claude API feature through which Claude reads and writes files that the application stores. `view` takes a `path` to either a directory or a file. For text files it may also carry a start line and an end line:

```json
{
  "command": "view",
  "path": "/memories/harvest.txt",
  "view_range": [1, 10]
}
```

Here the handler should return lines 1 through 10. An end value of `-1` means the rest of the file, so `[200, -1]` covers line 200 onward. The field is optional, so requests without it must work as well.